**Q: In Claude Code agent teams, if a teammate is spawned in plan mode, the lead reads and vets its plan before any code gets written, right?**

Not in that case. With agent teams (an experimental feature enabled by `CLAUDE_CODE_EXPERIMENTAL_AGENT_TEAMS=1`), a teammate spawned while the lead is in plan mode does send a plan approval request to the lead once planning is done. But if you haven't changed that teammate's permission mode since it was spawned, Claude Code approves the plan the moment the request arrives. The lead never reviews it.

After approval, the teammate leaves plan mode and starts implementing. The permission mode it works under is the lead's current one, with one exception: if the lead is still in plan mode, the teammate gets Manual.